**Q: In Claude Code's agent view, if I press `←` in an empty conversation and then quit, that session hangs around for five more minutes, doesn't it?**

That was the older behavior. Claude Code 2.1.326 (November 16, 2026) changed agent view so that quitting in this situation ends that session instead of leaving it running for 5 minutes. The situation is specific: you pressed `←` in an empty conversation and then quit in one of these ways:

- Ctrl+C twice
- Ctrl+D twice
- `/exit`

Any of the three ends the session. If you still see it running for 5 minutes afterwards, run `claude --version` and check whether your installation predates 2.1.326.